Farid has used Claude Code for a long time. He still gets the light colors he chose back then, and his Ghostty tab never shows a busy indicator, yet none of his settings files mentions either choice.

An older value probably explains it. For both `theme` (the interface color theme) and `terminalProgressBarEnabled` (the progress indicator on the tab or taskbar), a value in `~/.claude.json` from an older version of Claude Code applies when no settings file sets the key.

Farid can take over by setting the keys in any settings file, for example `~/.claude/settings.json`:

```json
{
  "theme": "dark",
  "terminalProgressBarEnabled": true
}
```

The indicator also depends on his terminal: Claude Code reports it only in ConEmu, Ghostty 1.2.0 or later, and iTerm2 3.6.6 or later.